**Q: When someone shares their screen with sound in a Zoom Video SDK session, my Windows app gets that sound through its own callback, doesn't it?**

It does. In the Zoom Video SDK for Windows, the `IZoomVideoSDKDelegate` interface has a callback named `onSharedAudioRawDataReceived(AudioRawData* data)`, which delivers shared audio from a screen share with audio. The Zoom plugin's Raw Audio Capture example, in Anthropic's knowledge-work-plugins repository, describes this audio as separate from participant audio. In the example's delegate class the override does nothing and holds only a comment, so any handling of screen-share audio is left for you to write if you need it:

```cpp
// Shared audio (from screen share with audio)
void onSharedAudioRawDataReceived(AudioRawData* data) override {
    // Handle shared audio separately if needed
}
```